`onSessionJoin` is the `IZoomVideoSDKDelegate` callback in which it is safe for a Zoom Video SDK app on Windows to start media. The Zoom plugin's Windows guide uses it to start audio, start video and subscribe to the local user's own video:

```cpp
void onSessionJoin() override {
    sdk->getAudioHelper()->startAudio();
    sdk->getVideoHelper()->startVideo();
    IZoomVideoSDKUser* myself = sdk->getSessionInfo()->getMyself();
    myself->GetVideoCanvas()->subscribeWithView(selfHwnd, aspect, resolution);
}
```